Reviewers at a newspaper open a stored conversation and find suggested headlines without the article that prompted them. The headline tool they license runs Claude on Amazon Bedrock, and its template merges the vendor's instructions and the reporter's draft into one system prompt.

The gap follows from how Enterprise Frontier Safeguards (EFS) treats an end customer that holds its own S3 bucket and KMS key. EFS keeps retained prompts and responses in customer-controlled storage, and the holder of that storage reviews Safety Cases. Transcripts delivered to an end customer in this position leave out the platform's system prompt and tool definitions. Anything the newspaper's reporters wrote that was placed in the system prompt is therefore invisible to the newspaper's reviewers.

The vendor should change the template so that the system prompt carries only its own instructions and no content from the newspaper's users.